Sofia's monorepo has `.env` files in several nested packages. She wonders whether `Read(.env)` in Claude Code's deny list is enough, or whether she needs wildcards.

Bare filenames in `Read` and `Edit` rules follow gitignore semantics and match at any depth, so `Read(.env)` and `Read(**/.env)` are equivalent. Either deny rule blocks any `.env` at or under a directory the rule anchors at, such as the current directory. On Claude Code v2.1.325 or later, the anchors also include each additional directory. Her nested packages are covered.

Those two forms leave a `.env` anywhere else unblocked, for example in another project or above every directory the rule anchors at. To block the filename everywhere, Sofia can anchor at the filesystem root:

```json
{ "permissions": { "deny": ["Read(//**/.env)"] } }
```

This rule blocks any `.env` anywhere on the filesystem.